**Q: So, funny story: our finance lead stopped getting the spend limit alert emails, and we suspect someone edited the recipient list. Can I find out whether the list changed and who is on it after the edit?**

Look for `platform_spend_limit_alert_emails_updated` in the Claude Compliance API activity feed. This activity records that the spend limit alert email addresses and role targets were updated for an organization.

```
GET /v1/compliance/activities?activity_types[]=platform_spend_limit_alert_emails_updated
```

The `alert_emails` field holds the updated list of alert email addresses, and `alerted_roles` holds the updated list of alerted roles. Check both, since alerts have role targets as well as addresses. Each is an array of strings showing the list after the update. They are optional and nullable, so either one can be absent or `null` on a record.